**Decision guide: is Claude the right fit for your support chat?**

Two separate questions decide whether a customer support chatbot should run on Claude. One asks whether a large language model (LLM) should handle part of the work at all. The other asks whether Claude suits the job better than other LLMs.

*Should an LLM such as Claude take on part of the work?*

- Do agents spend time researching or consulting several sources before they can reply? Claude can quickly retrieve, process, and combine information from vast knowledge bases, so a need for fast information synthesis points toward automation.
- Do the same questions arrive again and again in large numbers? Claude handles many similar queries efficiently, and your human agents can then concentrate on harder cases.

*Should that LLM be Claude?*

- Is natural, nuanced conversation a priority? Claude's language understanding supports context-aware exchanges that feel more human-like than chats with other LLMs.
- Are incoming queries often complex and open-ended? Claude covers a wide range of topics and inquiries without falling back on scripted responses, and you do not have to program extensive permutations of what a user might say.
- Do customers write in many languages? Claude converses in over 200 languages, so multilingual support scales without a separate chatbot, or an extensive translation process, for each language you support.

A team that answers yes in the first group has a case for automating portions of its support process. Answers of yes in the second group are the considerations that favor Claude in particular.